Fifteen tools appear on one Claude marketplace listing for B2B (business-to-business) data intelligence. Twelve carry a company prefix: `company_search`, `company_technographic`, `company_firmographic`, `company_intent`, `company_spend`, `company_cloud_spend`, `company_contracts`, `company_fai`, `company_operating_signals`, `company_install_time_series`, `company_gov_opportunities` and `company_gov_relationships`. The remaining three are `contact_search`, `contact_enrich` and `web_search`. Together they make up the tool set of the plugin Phoenix by HG Insights.